The TypeScript LSP plugin for Claude Code enables intelligent code navigation in TypeScript and JavaScript projects. Its listing in the claude.com plugin marketplace names three features: go-to-definition, which locates where something such as a function is defined; find references, which locates where something such as a variable is used; and real-time error checking. These work across the entire project.